# Worked example: deep research on battery suppliers with a dynamic workflow

An analyst asks an agent in Claude Managed Agents to compare 40 battery suppliers. The agent runs on the Claude API with the `multiagent_20261001` type, part of the multiagent orchestration beta and unavailable on Amazon Bedrock. Deep research is a standard case for dynamic workflows, alongside audits, migrations and cross-checking: the work has many pieces, the pieces can run in parallel, and the analyst wants the result sooner.

**Cap the spend first.** Each agent in a run consumes tokens. The developer sets a session budget, which limits the whole session's spend and includes runs. Amounts are in cents, so a $30 cap is "3000", just as "500" means $5.

**The agent writes the workflow.** A workflow is a program that runs many agents in phases and merges their results. This one has three phases: gather facts per supplier, verify them, and write the comparison. The workflow could select its researchers from a list supplied by the developer. Here no list was given, so it defines them itself.

**The server runs it.** This background execution is the workflow run. The program carries each supplier's findings into the verification phase without Claude relaying them.

**The conversation continues.** The analyst asks how far along the research is. The main session thread isn't occupied with passing results, so it checks on the run and reports. The developer tracks the run phase by phase and can open any of its threads to read.

**One limit appears.** The analyst wants the researcher for supplier 12 to dig further. The agent can't send follow-up messages to a run's threads, and the server archives each of them by the end of the run.